`anthropics/tap/ant` is the Homebrew name for `ant`, the CLI that handles Claude API sign-in on your own computer. The Homebrew route is for macOS:

```bash
brew install anthropics/tap/ant
```

A curl install script is the other ready-made option on macOS, and it runs on Linux and Windows Subsystem for Linux (WSL) too:

```bash
curl -fsSL https://platform.claude.com/install/ant.sh | sh
```